**Q: If I skip the workspace in a Claude API federated token request, does Anthropic just drop me into the Default Workspace?**

Omitting the value makes the server pick the federation rule's sole enabled workspace, whichever one that is. This works only when the Workload Identity Federation rule has a single enabled workspace. A rule enabled for all workspaces, or for several, requires you to name one, using `workspace_id` in the `POST /v1/oauth/token` body or `ANTHROPIC_WORKSPACE_ID` with the SDK:

```bash
export ANTHROPIC_WORKSPACE_ID="wrkspc_..."
```

When the Default Workspace is the one you want, name it the same way, by its `wrkspc_...` ID. The literal `default` is still accepted for that workspace, but the form is deprecated.